# Decision Guide: Which Pattern Does a Claude Code Plugin Command Need?

The file `examples/plugin-commands.md`, in the command-development skill of the plugin-dev plugin (repository anthropics/claude-plugins-official), sums up its examples as seven common patterns. The table matches each need to its pattern.

| The command needs to | Pattern |
|---|---|
| Run a plugin-provided Node.js script | Plugin script execution |
| Load a plugin configuration file | Plugin configuration loading |
| Generate output from a plugin template | Plugin template usage |
| Hand off a complex task | Agent invocation |
| Apply specialized knowledge | Skill reference |
| Check an argument | Input validation |
| Confirm that a required plugin file exists | Resource validation |

## Agent or skill?

Both are invoked in plain prose. For a complex task that should be delegated to a plugin agent, write the first sentence below. For specialized knowledge held in a plugin skill, write the second.

```markdown
Launch the [agent-name] agent for [task description].
Use the [skill-name] skill to ensure [requirements].
```

## Input validation or resource validation?

Each check runs in bash through the command's `!` and backtick syntax, and the choice depends on what could be wrong. If the doubt concerns a command argument, match it against a regular expression. Here `$1` is the first positional argument, `pattern` stands for the expression, and the output is OK or ERROR:

```markdown
Validate input: !`echo "$1" | grep -E "^pattern$" && echo "OK" || echo "ERROR"`
```

If the doubt concerns a file that the plugin requires, test for it under `${CLAUDE_PLUGIN_ROOT}`, the environment variable for the plugin's path. The output is YES or NO:

```markdown
Check exists: !`test -f ${CLAUDE_PLUGIN_ROOT}/path/file && echo "YES" || echo "NO"`
```